`file.ID` is the value to use as the local name when a C# client saves a file downloaded from a Claude Managed Agents session (beta). `file.Filename` was chosen by the agent or by whoever uploaded the file, so it stays out of the local path. It can still be printed beside the ID to show which file is which.

```csharp
await using var target = File.Create(Path.Combine(outDir.FullName, file.ID));
Console.WriteLine($"{file.ID} {file.Filename}");
```

In this code, `outDir` is the local directory that receives the files.